A machine learning engineer's pipeline marks every agent notebook edit as successful, even ones that clearly failed. His check looks for text in the output's `error` key and never finds any.

That check can't work. In the Claude Agent SDK for Python, the `NotebookEdit` tool, which edits a Jupyter notebook cell, returns an empty string in `error`. Failures are detected by checking `ToolResultBlock.is_error` instead.

The rest of the output describes the edit. `new_source` is what was written to the cell, and `old_source` is the previous cell source, present for replace and delete. `cell_id` appears when available. `cell_type` is `"code"` or `"markdown"`, `language` is the notebook's programming language, `edit_mode` is the mode used, and `notebook_path` names the file. `original_file` and `updated_file` hold the notebook content before and after the edit, which lets him compare the two versions.